Anthropic's `matter-close` skill, in the litigation-legal plugin of the claude-for-legal repository, closes legal matters but does not delete them. After closure, a matter keeps its row in `_log.yaml`, the plugin's matter log, and its files stay on disk. The skill explains the rule by calling closed matters "the training set for the portfolio's judgment." Closing moves a matter out of the active portfolio while the record itself remains.